**Say I'm halfway through a grow-pipeline run and HubSpot stops responding. Does Claude just quietly carry on, or does the whole thing crash?**

Neither. The grow-pipeline skill in Anthropic's small-business plugin tells Claude to name the connector that failed, whether that's Apollo, HubSpot or the mail connector, and then ask you what to do. You get three choices: retry the connector, fall back to files, or stop the run. In your example, Claude should tell you that HubSpot failed and wait for your answer. Falling back to files fits how the skill is built, since it already supports an uploaded customer CSV as input and a spreadsheet as the log when no CRM is available.